**All at once or bit by bit: choosing how a Claude reply is delivered**

A long answer from the Claude Messages API can reach the caller in two ways. One is a finished `Message` object returned in a single piece. The other is a sequence of server-sent events (SSE) that builds up the response step by step, so that a program can start handling the first words before the last ones exist. The incremental form is requested when the Message is created, by including the `stream` field with the value `true`.

```json
{ "stream": true }
```